`ccr_cross_session_message_accepted` is a Claude Compliance API activity type, listed by GET `/v1/compliance/activities`. It records that a message from one of a user's Claude Code cloud sessions was accepted into another session of the same user, where the receiving session requires a trusted device. Because a cloud session has no device, the server checks that the sending session requires a trusted device too. The activity does not contain the text of the message.